# Runbook card: Go dependencies for agents in `limited` sandboxes

Scope: Claude Managed Agents (beta), cloud environments, `limited` networking. The example module hosts `go.example.com` and `mods.example.com` are outside Anthropic's list of well-known public module hosts.

**Know before starting**

- Most modules from well-known hosts such as `github.com`, `golang.org` and `k8s.io` are fully served by the module proxy `proxy.golang.org` and the checksum service `sum.golang.org`. Anthropic maintains that list.
- For other modules, dependencies included, expect only cached versions from the proxy and a 404 from the checksum service. The 404 prevents a new `go.sum` entry. Versions already in `go.sum` need no lookup.
- Putting `proxy.golang.org`, `goproxy.io` or `go.dev` in `allowed_hosts` changes none of this. They keep accepting only some `GET` and `HEAD` requests.

**Environment setup**

- Leave these modules out of `packages`. That field installs too early for the agent to set `GOPRIVATE` or `GONOSUMDB`, so the install belongs in the session.
- For a version the proxy has not cached, list the module's host in `allowed_hosts`, plus any other host that stores its code.

**Agent commands**

Uncached versions need this in every session, ahead of the fetch, with commas between hosts:

```bash
go env -w GOPRIVATE=go.example.com,mods.example.com
```

A cached version fails only at the checksum lookup. It needs neither the `allowed_hosts` entry nor `GOPRIVATE`:

```bash
go env -w GONOSUMDB=go.example.com
```

When a project uses both settings, repeat each `GOPRIVATE` host in `GONOSUMDB`. Here `mods.example.com` is uncached and `go.example.com` is cached:

```bash
go env -w GOPRIVATE=mods.example.com
go env -w GONOSUMDB=go.example.com,mods.example.com
```

**Warning:** both settings switch off verification against `sum.golang.org` for the named hosts. Name only hosts you trust.